# Troubleshooting: finding a lesson in "Building with the Claude API"

Some topics in the Claude Academy course "Building with the Claude API" sit in a different section than a learner might first guess. These entries point to the right place.

**"I looked for streaming under Features of Claude."** Response streaming is in the first section, Accessing Claude with the API. That section also holds accessing the API, getting an API key, making a request, multi-turn conversations, system prompts, temperature and structured data.

**"The multi-turn lesson I opened is not the one about tools."** Two sections use similar titles. Multi-Turn conversations belongs to Accessing Claude with the API, while Multi-turn conversations with tools belongs to Tool use with Claude.

**"Where are web search and text editing?"** Both the web search tool and the text edit tool are lessons in Tool use with Claude. They follow tool functions, tool schemas, handling message blocks, sending tool results, using multiple tools and fine grained tool calling.

**"Code execution is missing from the tool use section."** The lesson Code execution and the Files API is part of Features of Claude. Its neighbors there are extended thinking, image support, PDF support, citations, prompt caching and the rules of prompt caching.

**"I need the Claude Code lessons."** Open the section named Anthropic apps - Claude Code and computer use. It contains Anthropic apps, Claude Code setup, Claude Code in action, and Enhancements with MCP servers, where MCP means Model Context Protocol.